# Turning on an iOS service your app needs in one simulator

An app may need an iOS service, push notifications for example, that is still off because Claude Code Desktop (Claude Desktop v19.28495.0 or later) turned it off to save memory. In the iOS Simulator pane, a macOS public beta, click **Some services off** if you see that button, or open **Device > iOS services**, and then select the service. For all services in that one simulator, the same menu has **Turn all on**. Restart the simulator whenever the menu lists a service as **On at next start**.